**I understood thinking to be a separate bucket of tokens, paid for once and unrelated to input or output. Correct?**

No, on both counts. On the Claude API, thinking (the reasoning Claude produces in thinking blocks) is counted inside the output total of the response that generated it. `usage.output_tokens` already contains it, and the thinking token figure tells you what share of that total was reasoning.

It also comes back. An agent with thinking sends each response to the API again as part of the conversation history, thinking blocks included, so that same reasoning returns as input on later requests. In a tool loop, thinking from the first request is output there, then input on the request that carries the tool result.